**A session's mods folder in Claude Code 2.1.326**

The mods folder of a Claude Code session was affected by a change in version 2.1.326 (November 16, 2026): edits in that folder began asking more often. Alongside this, sandboxed commands were changed to write to fewer folders. If every edit asks, remove any link in the mods folder that points to an unreadable path or a network path.